**Minimal Python browser agent with a provider's driver?**

*New to this. What's the smallest Python script that gets Claude to browse a page?*

This uses the beta browser toolset in the Anthropic Python SDK with `claude-opus-5-6`. The driver is the object that operates the browser. `example_browser_provider` and `ExampleBrowser` are made up, so substitute a real provider's package and driver class and set them up per that provider's docs.

```python
from anthropic import Anthropic
from example_browser_provider import ExampleBrowser  # made-up provider

client = Anthropic()
with ExampleBrowser() as browser:
    runner = client.beta.messages.tool_runner(
        model="claude-opus-5-6",
        max_tokens=1024,
        tools=[browser],
        messages=[
            {"role": "user", "content": "Open example.com and tell me its heading."}
        ],
    )
    for message in runner:
        print(message)
```

The tool runner runs the agentic loop, and the `for` statement prints each message. Since the runner never closes the driver, the script manages it with a `with` block. `Anthropic()` calls the Claude API.